A data engineer wants her agent to compare each person's spending against a single field buried in an API reply, and she wonders how generated code gets at that field. Programmatic Tool Calling (PTC) on the Claude API is the fit: Claude writes code that calls tools in the code execution environment and handles their results there.

The Claude Cookbook's Python example (November 24, 2025; Anthropic Python SDK >= 0.72) shows how. After gathering results from `get_custom_budget`, the tool that checks for a custom travel budget exception, `claude-sonnet-4-6` parsed each result with `json.loads` before reading its fields:

```python
import json

for i, emp_id in enumerate(exceeded_ids):
    budget_info = json.loads(budget_results[i])
    actual_budget = budget_info['travel_budget']
```

Here `exceeded_ids` lists the three employees over the $5,000 standard limit, and `budget_results` holds one tool result for each. Parsing comes first, and the lookup of `travel_budget` follows.